**The 500 ms threshold for padding Zoom audio with silence**

500 ms is the point at which a pause between Zoom audio chunks gets padded with silence; anything shorter passes through with nothing inserted. The aim is continuous playback of the recording. For a qualifying gap, the number of 20 ms silent frames is `Math.floor(gap / MS_PER_FRAME)`, where `gap` is the current timestamp minus the last one, and those frames are written ahead of the newly arrived buffer. The check runs in the `client.onAudioData` callback of the audio recording example, built on `@zoom/rtms`, in the RTMS skill of the partner-built Zoom plugin.

```javascript
const MS_PER_FRAME = 20;

const gap = timestamp - lastTimestamp;
if (gap >= 500) {
  const silentFrames = Math.floor(gap / MS_PER_FRAME);
  for (let i = 0; i < silentFrames; i++) {
    audioStream.write(generateSilentFrame(MS_PER_FRAME));
  }
}
```